Human review of agent work is what the interface is increasingly about, Eric Liu said when Anthropic asked him to look six months ahead at how his company's product would change. Liu is a product manager at Notion, which ships Claude agents built on Claude Managed Agents. He summed up Notion's role in that shift with one line: "We are the translation layer to agents."